A support lead named Hana notices that one of her agents can no longer send requests to Claude, although the group's shared monthly amount still has room. She wants to understand what actually stops someone.

In a Claude pooled budget, the single monthly amount a group shares, every request counts twice: once against the member's own limit and once against the pool. A member stops under either of two conditions. One is that their own limit runs out. The other is that every pooled budget they can use is used up. Since the pool available to Hana's agent is not empty, the agent has reached the first condition, the personal limit. A member with personal room left would still stop once all the pooled budgets available to them were spent.